**Worked example: four requests to Claude with the Elastic plugin**

Suppose an engineer has added the Elastic plugin for Claude and makes four requests over a working day. Each request corresponds to one skill, as the plugin's listing on claude.com describes them.

The first request is to create an Observability project on Elastic Cloud and manage its IP traffic filter. This falls to `cloud-provisioning`, which provisions and operates Elastic Cloud infrastructure. It creates, connects to, updates and deletes Serverless projects of the Elasticsearch, Observability and Security types, and the traffic filters it manages include IP and AWS PrivateLink filters.

Next, the engineer wants to query some data. The `elasticsearch-esql` skill writes and runs queries in ES|QL, the Elasticsearch Query Language. It discovers the schema, picks commands supported by the cluster's version, and executes them through the elastic CLI.

The third request is for an anomaly detection job on a data stream. The `elasticsearch-anomaly-detection` skill creates and manages Elastic machine learning (ML) anomaly detection jobs via the API. It can set up a job on an index as well as a data stream, configure jobs and datafeeds, and open, start or stop them.

Finally, the engineer reports that an Elasticsearch cluster shows yellow status with unassigned shards. The `elasticsearch-cluster-health` skill is meant for non-green clusters, including red status and allocation failures. It diagnoses the cluster and surfaces the single most likely cause along with remediation.